Buying something from a live app displayed inside a Claude chat isn't possible, since a connector's in-chat views don't support purchases. As for who stands behind what such an app displays, responsibility for the content rests with the developer who provides the connector. Both points apply to third-party interactive connectors, the connectors that render usable interfaces in a Claude conversation.